Claude Code Action confines Claude to the context in which it was triggered. Claude has access only to the repository and to the pull request or issue where the trigger happened. For that reason, the documentation in anthropics/claude-code-action lists "Execute Commands Outside Its Context" among the things Claude cannot do when it runs as this GitHub action.